When checking the data handling status of PDFs sent to Claude, the endpoint that matters is `/v1/messages`, which belongs to the Messages API. The choice of model matters too, since Covered Models are subject to restrictions. With that qualification, the Claude Platform feature called PDF support is listed as eligible for zero data retention.